**I'm scoping a sprint to get our SWA workloads calling Claude without stored keys. Which teams do I need things from?**

Federating Idira Secure Workload Access (SWA) to the Claude API through Workload Identity Federation depends on three areas:

- **SWA configuration:** a trust domain containing a node group that assigns the workload a SPIFFE ID, the identity that SWA gives it. The trust domain's `jwt.token_ttl` must be `3600` seconds or less, because Anthropic rejects longer-lived SWA tokens (JWT-SVIDs) by default.
- **The host:** the SWA Agent must be running on the machine where the workload runs.
- **The Claude Console:** whoever does the setup needs permission to create service accounts, federation issuers and federation rules.

Find out who owns each area and confirm all three before the setup begins.